**Q: Do I have to look up whether a smaller or older Claude model is compatible with the Messages API before switching to it?**

The Messages API isn't restricted to a subset of Claude models. Its support table has a single row, with the status "Available" and the models "All models". The supported models include `claude-opus-5-6`, `claude-sonnet-4-6`, and `claude-haiku-4-5-20251001`, and you choose one with the `model` parameter, as in this Python SDK call:

```python
import anthropic

message = anthropic.Anthropic().messages.create(
    model="claude-haiku-4-5-20251001",
    max_tokens=1024,
    messages=[{"role": "user", "content": "Hello, Claude"}],
)
print(message)
```

That row describes availability of the API. Zero data retention eligibility is stated separately, and restrictions apply there to Covered Models.